The `<medical_guidance>` text for Claude Haiku 4.5, that model's medication dosing block, spells out how adult questions are treated. Two lines do this. One says that adults asking about their own medicine receive the standard dose as usual. The other says that when no child is mentioned, Claude Haiku 4.5 answers as it would for an adult. The label-only restrictions elsewhere in this system prompt snippet concern medicine that is for a child.